**How do I let only one team use a tunneled MCP server?**

We've got a Claude Enterprise MCP tunnel with routes to several internal servers. One of them, for our deployment tooling, should be usable by the platform team alone. Does the tunnel sort that out per member?

**Answer:** The tunnel won't do this for you, so enforce the restriction on the deployment server itself. Two properties explain why. First, the tunnel doesn't authenticate to your MCP servers. Second, Claude can call a route, the path along which your proxy forwards requests to a server, on behalf of any member.

Require OAuth on the server, as you should on every MCP server behind a tunnel, and restrict access there so that only your platform team is allowed in.